**Why archived service accounts are missing from the list**

A plain request for an organization's service accounts on the Claude API returns no archived ones, which can make an archived account seem to have vanished. Showing them takes an explicit opt-in on List Service Accounts: add the boolean query parameter `include_archived` with the value `true`, since omitting it means false. As with any call to this endpoint, the credential must be an `org:admin`-scoped OAuth access token, not an Admin API key.

```
GET /v1/organizations/service_accounts?include_archived=true
```